Fatima has gone back to college after ten years in retail management. She wants to tell an AI tool about herself as a learner, but with the chat window open she realizes she doesn't know what to say.

The AI Fluency for Students course on Claude Academy starts one step earlier. To prepare a personal learning context document, a reusable record of learning context and goals for future AI collaborations, learners do a self-reflection of about 5 minutes before engaging with AI. The reflection covers three areas: academic context, learning style and challenges, and AI experience and goals. Fatima should close the chat, spend those five minutes clarifying her own position as a learner, and then return. When she shares the results with an AI, she should be careful and protect her own privacy and that of others.